**Proxying Company Portal and Web Account Manager sign-in**

To put a proxy in front of sign-in handled by Company Portal on a Mac or by Web Account Manager on a Windows PC, push OS-level proxy settings from the device's MDM. Those two brokers read the operating system's configuration. In Claude Desktop on 3P, the feature that relies on them is brokered Microsoft Entra sign-in.